**Briefing: where the legal boundary appears in an estate and tax brief**

Anthropic's Claude for Financial Advisors plugin includes the estate-and-tax-brief skill, which compares a household's estate plan with its account titling and beneficiaries and ranks mismatches as High, Medium or Low, highest consequence first. The skill regards that ranked list as the point of the brief, and it states the limit on legal advice in more than one place.

**At the top of the file.** The brief must carry a short standing note in plain English: the document is a summary prepared to support the advisor's review, it flags items to discuss with the household's estate attorney, and it is neither legal advice nor a legal review of the plan. The skill's reason is that the file may be read by other people without the surrounding conversation. The note sits directly above the Executive Summary, the two or three plain-English sentences on the household's overall estate-funding picture that also disclose when a source never answered. Apart from the note, only the title and a prepared-on or confidentiality line may precede that summary; no content section may.

**Beside document observations.** Wherever they appear, these are described as points to raise, not conclusions about whether the plan is sound.

**On every flag.** Regardless of tier, each flagged mismatch closes by recommending that the advisor bring in the household's estate attorney before advising the client on next steps, with the attorney's name when a source gives one. This referral is what the skill provides instead of a fix, and it matters most on High flags. The note at the top does not substitute for it, since someone who reads only the flag needs to find the referral there.

**Confidentiality.** Estate, beneficiary and meeting-note data is treated as confidential, so the brief includes only what the review needs.